A property-management platform has tenant-messaging services in several languages, all with SPIRE identities, and the team must decide how each hands its identity token to the Anthropic SDK.

For Workload Identity Federation, the SDK can get the JWT-SVID (SPIRE's signed token) in two ways. The first is a file: spiffe-helper, a sidecar utility, keeps a fresh token in a file that the SDK reads. This takes the least code and works in every SDK language.

The second is a token provider passed to the SDK, which fetches the JWT-SVID from the SPIFFE Workload API, so spiffe-helper is not needed. It requires a Workload API client library in the application's language; Python (py-spiffe) and Go (go-spiffe) have mature ones. The Java SDK doesn't accept a token provider. For one pattern across all services, choose the file.